**Our `allowedMcpServers` list excludes `claude-code-remote`, so why can Claude still call `list_repos`?**

That kind of block leaves the repository tools in place. If you block `claude-code-remote`, the MCP server Anthropic's control plane attaches to Claude Code cloud sessions, through a `managed-mcp.json` file, the `disableSideloadFlags` setting, or an `allowedMcpServers` list, new sessions still load its repository tools. These can include `add_repo`, `check_repo_access`, `list_repos`, and `register_repo_root`. In a self-hosted environment (public beta, Team and Enterprise plans), remove them with deny rules for all three server names. This requires Claude Code v2.1.301 or later.

```json
{
  "permissions": {
    "deny": [
      "mcp__Claude_Code_Remote",
      "mcp__claude-code-remote",
      "mcp__bf7c680d-5fdc-5ef4-b4a0-abadb619bf0a"
    ]
  }
}
```